**Q: Which part of the Regulatory Legal plugin sends out the regulatory digest, and where is its schedule defined?**

The digest comes from `reg-change-monitor`, the scheduled agent in the Regulatory Legal plugin for Claude. It checks regulatory feeds and posts a digest filtered by the materiality threshold, which the plugin's `cold-start-interview` skill learns from you so that the monitor surfaces signal instead of noise. The agent runs at the cadence set in this file:

```
~/.claude/plugins/config/claude-for-legal/regulatory-legal/CLAUDE.md
```

To find out how often the agent runs for your installation, check the cadence recorded in that CLAUDE.md file.